**Why ask Claude for a "skill" for our review cycle? And does it really matter what order I describe the steps in?**

Both choices shape what you get in Claude Cowork. Opening with "Help me build a /manager-review skill" makes the output a reusable process. You author it once, and every manager inherits the same steps when they run it.

Order matters because it tells Claude the sequence your cycle instructions expect. Listing gather input, score, then draft makes the skill match the process you already trained managers on. The recommended prompt does this in one sentence: "The skill should walk a manager through gathering input, scoring against our competencies, and drafting the review in our template." Claude builds the skill from the framework, rating definitions and template in your working folder.